**Pattern: a callback that fetches the gateway token itself (Python sketch)**

Normally a self-hosted Claude Managed Agents server with the `oauth_exchange` credential supplier calls your OAuth token endpoint itself, sending just `grant_type` and the assertion from your callback. Adding `client_id`, `scope`, `params`, or `auth` to `exchange` handles endpoints that want more. For an endpoint those fields can't satisfy, remove `exchange`:

```yaml
inference:
  credentials:
    supplier: oauth_exchange
    assertion:
      url: "https://app.example.com/assertion"
      auth: { type: mtls, cert_file: /run/cma-server/extension-files/client.pem, key_file: /run/cma-server/extension-files/client.key }
```

These paths assume Kubernetes, where the certificate files and any client secret sit in a Secret named by the chart's `server.extensionFiles.secretName`. There, `cert_file`, `key_file`, and `secret_file` point under `/run/cma-server/extension-files/`.

The callback now obtains the access token and returns it in `assertion`, and the server sends that value to the model gateway. It receives a `POST` whose JSON body has `version`, `purpose` (`"inference"`), `session` (with `id`, `agent_id`, and `environment_id`), `principal`, and `request_id`. In this sketch, the two `fetch_` functions are your own code:

```python
def handle_callback(body):
    principal = body["principal"]
    issuer, subject = principal["issuer"], principal["subject"]
    if issuer == "cma" and subject == "server":
        token = fetch_server_token()
    else:
        token = fetch_user_token(issuer, subject)
    return 200, {"assertion": token, "reuse": "session"}
```

The branch relies on `principal`, which identifies the session's creator. An issuer of `cma` with a subject of `server` means the server API key created it. For a single sign-on caller, `issuer` holds that caller's `issuer_url` and `subject` holds the caller's subject. The function reads only the keys it needs, so unknown fields are ignored, as they should be. The reply uses status `200`.